**Copied config folders and plugin pre-approved tools**

A copied config folder, of the kind found on self-hosted runners, affects plugins differently following Claude Code 2.1.361 (January 6, 2027). In sessions that use one, some plugins' pre-approved tools may turn off, and Claude Code shows a warning. The tools stay off until the plugin is updated or reinstalled on the runner's host and the runner is restarted.